Developers on Amazon Bedrock, Microsoft Foundry, or Claude Models on Google Cloud (Google managed) who want Claude to continue working while a tool result is pending can do so only through the Messages API, as of December 9, 2026. Those on the Claude Platform, Claude Platform on AWS, or Claude Models on Google Cloud (Anthropic managed) have it in Claude Managed Agents as well as the Messages API. This split applies to Anthropic's async tools.